The `mailchimp-account-audit` skill belongs to Mailchimp Skills – Automations.app, a Claude marketplace plugin. As the listing describes it, the skill audits a Mailchimp account using either sanitized reports or settings that the user provides. From that material it prioritizes fixes in four areas: audience, campaign, deliverability and automation.